**What are the catches with live text previews?**

*I'm evaluating event deltas in Claude Managed Agents for a chat UI. What will bite me later?*

Event deltas (beta, header `managed-agents-2026-04-01`) stream the agent's response text while the model is still generating it. Plan around four limits:

1. **Best effort.** The server might shed deltas under load, which leaves you with only the beginning of the text.
2. **No replay.** Reconnecting does not bring back deltas you missed.
3. **One thread, text only.** A connection previews assistant text on the thread it is reading. Tool use, tool results, and MCP results get no preview.
4. **Never persisted.** `event_start` and `event_delta` exist only on the live stream.

The buffered `agent.message`, emitted once the model request completes, is the authoritative record in every case.